**`ant apply` refuses one of our agents on an older laptop**

*We track Claude Managed Agents config in our repo. A teammate with an older `ant` install gets a refusal on an agent that applies fine for me. Is this workflow even the intended one?*

It is the recommended flow. You keep one file per agent, environment, memory store, vault or deployment and one directory per skill, and the `ant apply` command of the Anthropic CLI (`ant`) syncs them to the Claude API, creating or updating what differs.

Check your teammate's version first. `ant apply` needs `ant` 2.18.0 or later, because earlier versions can refuse to apply some agents and deployments:

```sh
ant --version
```

If the number is below 2.18.0, upgrading is the first thing to try.